**Reviewing older Compliance, Analytics, and Admin API calls**

Integrations written from examples before September 1, 2026 may be missing a header, because that is the date the guides for these endpoints started to show it. The affected calls are those to the Compliance API, the Claude Enterprise Analytics API, and the Admin API's Claude Enterprise endpoints for spend limits and user management. They follow the same convention as other Claude API calls, so every request should include `anthropic-version`.